**Q: Wonder plugin for Claude: image tools and action tools, exact names?**

There are five in all. Wonder, the Claude marketplace plugin for creating and editing designs on a canvas of real code, lists three image tools: `fetch_image_content`, `fetch_image_description` and `prepare_image_upload`. The first two use the `fetch_` prefix, one named for an image's content and the other for its description, while the third is named for preparing an upload. Its two action tools are `list_actions` and `execute_action`. Mind the spelling when you refer to them, because `list_actions` is plural and `execute_action` is singular. Wonder's listing provides the names without parameters or descriptions.